Deep into paging through a huge Cowork session, a film-production company's downloader gets a 429, discards its progress and starts over. The developer is drafting a request for a higher quota.

The error body deserves a look first. On very large sessions, the Compliance API local session messages endpoint (Claude Enterprise only) might return a 429 with `error.details.error_code` equal to `transcript_read_server_busy`. This does not mean the organization went over a rate limit. Pause for the number of seconds given in the `retry-after` header, then repeat the identical request, with the same `page` cursor if it had one. A 400 saying the page is too large is different and should not be retried.

```python
if resp.status_code == 429:
    details = resp.json()["error"].get("details") or {}
    if details.get("error_code") == "transcript_read_server_busy":
        time.sleep(int(resp.headers["retry-after"]))
        resp = requests.get(url, headers=headers, params=params)
```